Bea, an operations analyst, had Claude build an interactive page for weekly figures and set up a task that runs on a schedule. A technician is about to delete the app's data folder to fix a problem, and she worries that the page and the task's wording will vanish.

Claude Desktop on third-party (3P) stores both outside the application-data directory. It writes live artifacts (interactive pages) and the instructions of scheduled tasks to `~/Claude/` in the user's home directory, or to `~/Documents/Claude/` on legacy installs. That folder stays when the application-data directory is deleted.

Bea can browse `~/Claude/` directly to see the files for herself. The separation matters for backups too: a copy of only the application-data directory leaves out the live artifacts and scheduled-task instructions that are in `~/Claude/`.